A parking-payments team treats a passing `terraform plan` as permission to deploy. One developer proposes adding `replace_triggered_by` to a resource managed by the Anthropic Terraform provider and asks whether the plan would catch any trouble.

It may not. When `deletion_protection` is on (the default for resources that have it), the provider refuses to replace the resource, but the point of failure depends on the cause:

* A configuration change that replaces the resource makes the plan fail.
* A replacement forced by `-replace`, `replace_triggered_by` or a tainted resource makes the apply fail, even after an error-free plan. Terraform does not inform the provider of these forced replacements.

The second case is riskier, because resources that depend on the protected one can be destroyed before the apply stops. The team should set `deletion_protection = false` in an apply of its own before any forced replacement runs.